Resources, prompts and tools are three things that a Model Context Protocol (MCP) server can register, and each has a different consumer. A resource exposes read-only data at a URI, which the client application reads and attaches as context. A prompt is a message template that a user invokes by name. A tool covers anything the model should call, operations with side effects included.